Four queries kept being re-run in finance work at Anthropic, so the finance and strategy team encoded them as reusable skills in Claude Cowork. Explaining why a figure changed, instead of just flagging the delta, became the variance analysis skill. Turning a description of the desired view into an interactive HTML dashboard became the dashboard builder. Standard reports went to the financial statements skill, and ad-hoc questions went to the insight agent.